Halfway through a chapter on the Sicilian Defense, the opening repertoire that a chess-coaching app requested from `claude-opus-5-6` simply ends, because the response hit its length limit. The app's retry button asks the same question again and gets back a new repertoire, while the coach only wanted the missing chapters.

Resumable Messages, a beta feature of the Claude API, is built for this. It lets a single assistant turn span several requests. When a long response stops early, the API can pause the turn and hand back a resumption token. The app sends a later request with that token and the complete blocks received so far, and Claude carries on from the stopping point instead of beginning again. Requests use the beta header `resumption-2026-10-08`. The feature is meant for long responses, and a short one might not receive a token.